**How to set up Claude enterprise search as an Owner**

On Team and Enterprise plans, Claude's enterprise search project, "Ask Your Org", is enabled by default within Admin settings. Other members still cannot use it until an Owner finishes the initial setup. The Owner controls which apps are connected to the project, and every user has to authenticate with those apps before using them.

1. Click "Ask Your Org" in the menu on the left of the screen.
2. Click "Set up for your org". The alternative button, "Disable", turns the project off for your team.
3. Connect tools when prompted. A connector is the integration between Claude and a work app, and you must choose one for Documents and one for Chat. Email is recommended but optional. Only enabled connectors will be available in the project.
4. For any other tools the team needs, click "+ Add more". Choose "Select another MCP" to open the Connectors directory, or choose "+ Add custom connector".
5. Click "Next".
6. Edit the project name on the last screen. The left panel displays it in the format "Ask [Name field]", so entering "Acme" produces "Ask Acme".
7. Enter a description and click "Finish set up."

**Removing the project later.** If the organization stops using enterprise search after setup, the project remains in users' accounts until an Owner manually disables the feature organization-wide. To do that, locate "Ask Your Org" and click the "Disable" button.